**Monday slide and a same-minute alert: one data feed or two?**

*I owe leadership a weekly Claude Code summary, and I also want to be notified the moment usage spikes. Can one integration do both?*

Plan on different tools for the two jobs. The Claude Code Analytics API suits the weekly summary. It returns daily aggregated metrics such as sessions, lines of code, commits, pull requests, and estimated cost, one UTC day per request, for Claude Code usage on the Claude API.

It can't drive the alert, because it has no real-time data: the metrics are daily aggregates, and responses include only data older than 1 hour. For real-time monitoring, custom metrics, or alerting, consider Claude Code's OpenTelemetry integration. The Analytics API is the simpler of the two, offering more detail than the Claude Console's Analytics dashboard without OpenTelemetry's complexity.